Marisol keeps the infrastructure code for a regional bookstore chain. The chain's ordering assistant is a Claude Managed Agents agent, and she wants it to work without starting helper threads. She manages it with the `anthropic_beta_agent` resource of the Anthropic Terraform provider, which is in public beta.

The setting she needs is `multiagent.multiagent_20261001.subagents`, which decides whether the agent can spawn session threads. It takes one of two optional nested attributes. The `disabled` block has no fields, so she writes it empty:

```terraform
multiagent = { multiagent_20261001 = { subagents = { disabled = {} } } }
```

If she later allows threads, she switches to `enabled`. That block accepts two optional attributes, `inline_agents` and `predefined_agents`. Because `subagents` defaults to enabled, Marisol has to write `disabled = {}` explicitly to turn spawning off.